An account that shows **Linked** in Anthropic's Verification Portal can still have a task outstanding, depending on why you linked it. When the account is an AWS account or a Google Cloud project and your purpose is the Cyber Verification Program, linking isn't the last step. What remains is to turn on program access for the linked account.